**Q: What goes in Server URL for a Claude for Government connector? We have a short internal link that forwards to the real server, and I'd like to use that.**

Skip the short link. **Server URL** is the address of the server's Model Context Protocol (MCP) endpoint, and it should be the address the server answers on, not one that redirects to it. Find out where your link forwards to and enter the endpoint's own address. The URL must also begin with `https://`, so a plain `http://` address won't do. You fill in this field after going to **Settings > Config**, opening the **Connectors** card and clicking **Add connector**.